**One OAuth app, two capabilities: signing in with Claude plus Linked billing. Whose test-and-publish procedure wins?**

Use the Linked billing one, titled "Test and publish your app." It governs testing and publishing whenever a Sign in with Claude app also offers Linked billing.

That procedure doesn't replace the sign-in rules, which still apply to the app. For example, a new homepage hostname on a live app limits sign-in to test users until Anthropic approves it. Check your client type too: only a confidential client, whose back end authenticates with a signed JWT or a client secret, can add Linked billing. Sign in with Claude is a beta service whose endpoints, parameters, and behavior can change.